**Q: My MCP server already exposes tools and resources. What would prompts add?**

Prompts package those pieces into ready-made tasks. In the Model Context Protocol (MCP), a prompt is a reusable set of user and assistant messages, and it acts as a pre-built workflow that combines the server's tools and resources to accomplish a specific task. When a client invokes one, the server returns the complete prompt, the client sends it to Claude, and Claude executes any tool calls needed to fulfill the request. In the example project from the Claude Academy course on Claude with Google Cloud's Vertex AI, a user selects the "format" prompt, chooses a document, and receives it rewritten in Markdown.